A Google Cloud token entry is an entry in the secrets file of Claude Code's self-hosted Agent Proxy that sets `identity: gcp_access_token` or `identity: gcp_id_token`. After adding or changing one, restart the proxy. Then, on claude.ai, add a new custom connector to a Claude Tag bundle, enter the entry's hosts in **Allowed websites**, set **Credential type** to the matching type in the **Self-hosted agent proxy** group, fill in that type's field, and click **Connect**. This requires permission to manage your whole organization, and one of its self-hosted environments must have an Agent Proxy key that isn't revoked or expired.